A `github_repository` resource belongs to the session in Claude Managed Agents (beta), so it is listed in `resources` on `client.beta.sessions.create`. `url` identifies the repository, `mount_path` sets its location, `authorization_token` supplies the token and `checkout` selects the branch. In TypeScript, with `agent` and `environment` already created:

```typescript
const session = await client.beta.sessions.create({
  agent: { type: "agent", id: agent.id, version: agent.version },
  environment_id: environment.id,
  resources: [
    {
      type: "github_repository",
      url: "https://github.com/owner/repo",
      mount_path: "/workspace/repo",
      authorization_token: process.env.GITHUB_TOKEN,
      checkout: { type: "branch", name: "main" },
    },
  ],
});
```